A build script for a knitting-pattern assistant assembles the names of experimental Claude features by lowercasing the feature's title, adding hyphens and appending a date. Ravi Menon wrote it after noticing that such names look regular, and now its output is being refused.

Claude API beta names, the strings that enable experimental features through the `anthropic-beta` header, only typically follow `feature-name-YYYY-MM-DD`. An invalid name returns a `400` error. The title is no safe guide either: the context editing beta is named `context-management-2025-06-27`.

Each feature's documentation states the exact name to send, so Ravi deletes the script and copies the string. In the Python SDK it goes in `betas`, and the SDK sends the header:

```python
client = Anthropic()

response = client.beta.messages.create(
    model="claude-opus-5-6",
    max_tokens=1024,
    messages=[{"role": "user", "content": "Hello, Claude"}],
    betas=["context-management-2025-06-27"],
)

print(response.content)
```